The riv2025-long-horizon-coding-agent-demo repository, which Anthropic built for the AWS re:Invent 2025 demo and has since archived, contains hardcoded values and structural issues, according to its LEARNINGS.md. That file says they "must be changed" before anyone other than the original author can use the repo. It also limits the scope of the work: "None require logic changes", and every one of the items is a configuration-level fix.